A travel agency's engineer is setting up a virtual display where an agent will work in a desktop booking program and, later, in a web-based supplier portal. His first instinct is to choose the largest resolution available.

For Claude's computer use tool, which controls a desktop through screenshots, mouse and keyboard, smaller displays are recommended:

| Kind of work | Recommended resolution |
| --- | --- |
| General desktop tasks | 1024x768 or 1280x720 |
| Web applications | 1280x800 or 1366x768 |

He can therefore run the booking program at 1280x720 and the portal at 1366x768. Resolutions above 1920x1080 are best avoided, because they can cause performance issues. If one screen does need a higher resolution, his application must scale coordinates accurately, since Claude reports positions in the pixel space of the screenshots it is given.